**Q: I always assumed `curl: (23)` during the Claude Code install was a network glitch. I keep retrying and it keeps failing while saving `install.cmd`.**

The code alone doesn't settle it; what curl was doing matters. When `curl: (23) client returned ERROR on write` or `curl: (23) Failure writing output to destination` appears while saving `install.cmd` or an apt signing key, download to a folder you can write to.

The connectivity advice applies to other cases: `curl: (56) Failure writing output to destination`, and `curl: (23)` coming from a piped command of the form `curl ... | bash`. For those two, check your connectivity or install Claude Code with an alternative installer.